**Changing one detail of a Claude API user profile**

A platform that needs to edit a single detail on an existing user profile does not have to resend the whole record. The Claude API applies only the fields present in the request body, and everything omitted keeps its stored value. A user profile here means the record of an end-user, a resold-to company or another entity that the platform serves. The operation with this partial-update behavior is Update User Profile, called with the POST method:

```
POST /v1/user_profiles/{user_profile_id}
```